The browser toolset of the Claude Messages API, declared in `tools` with `type: "browser_toolset_20260801"`, counts `navigate`, `new_tab`, `close_tab`, `list_tabs` and `switch_tab` among its members. Each one has a key of the same name in the toolset's `configs` object, where its overrides go. The matching config types are `BrowserNavigateConfig`, `BrowserNewTabConfig`, `BrowserCloseTabConfig`, `BrowserListTabsConfig` and `BrowserSwitchTabConfig`, each optional or null. A member with no key uses its defaults.